**When a directory server has no health rating yet**

An MCP server submitted to the Claude directory can lack a Healthy, Worth a look or Degraded rating for two reasons. If it is still unpublished, health isn't shown until publication, and the developer portal's badge reads Not live. If its request errors haven't been measured so far, the badge reads Not enough data; these beta metrics refresh on a daily schedule.